**Editing provider_config on an external key that's in use**

*Our workspace uses an `anthropic_external_key`. We want a different encryption key now. I was going to edit `provider_config` on that resource, or else detach the key and attach another. Which is cleaner?*

Neither is possible. In the Anthropic Terraform provider, the `provider_config` of an `anthropic_external_key` resource can't be changed once any workspace uses that key. The attachment itself is permanent too: after an encryption key is attached to a workspace, you can't detach it or replace it with another.

The way to use a different key is to create a new workspace with that key. Because the attachment can't be undone, confirm that you have the right key before you attach it to the new workspace.